Kenji wrote three async Python functions for a library-catalog exercise, one each for searching titles, checking loans and listing holds. Each carries the `@tool` decorator, but they sit loose in the file and he doesn't know how to package them as one unit.

In anthropics/agent-sdk-workshop, the workshop materials for the Python Claude Agent SDK, `@tool`-decorated async functions are bundled into a server with `create_sdk_mcp_server`:

```python
my_server = create_sdk_mcp_server(name="...", tools=[...])
```

The `name` argument is a string that names the server, and `tools` is the list of decorated functions. Kenji gives the server a name and puts his three functions in the list.

Bundling is the middle step of adding a tool category, a group of tools that attendees can pick. It happens in `02-breakouts/_shared/tool_library.py`, after defining the functions and before adding an entry to the `TOOL_CATALOG` dict at the bottom of that file.